**Q: Minimum config for a Zoom Rivet client?**

Two options are required: `clientId` and `clientSecret`. The Zoom plugin's rivet-sdk skill sorts Rivet client options into three tiers, and those two make up the first. The second tier, marked as often required, contains `webhooksSecretToken`. The third tier is conditional, meaning that the need depends on your setup, and it contains `accountId`, `installerOptions`, `receiver`, `port` and `tokenStore`. Start with the two required values, expect that you may well need `webhooksSecretToken` too, and then check the five conditional options against your app. Configuring options is step three of the skill's Rivet lifecycle, after choosing modules and auth models.